**`--repository-folder` for the Claude Code self-hosted runner**

`--repository-folder` is a self-hosted runner option added in Claude Code 2.1.328 (November 19, 2026). At `--capacity 1`, it names the folder that sessions use for a repository, in place of the repository's path under the base folder, which can't be a symbolic link. The same release changed runners at `--capacity 1` to refuse a session earlier when the path of a repository that the session pushes to is a symbolic link.